# How async hooks behave in Claude Code

A hook is a user-defined action that Claude Code runs automatically at a point in its lifecycle. On most events, Claude waits for the hook to finish. A command hook (`type: "command"`) with `"async": true` runs in the background instead, and several constraints follow from that.

**Process model.** Every execution starts a background process of its own. If the event fires five times, five separate processes are created.

**Delivery to an idle session.** An async hook reports to Claude through the `additionalContext` and `systemMessage` fields of its JSON response. When the hook finishes while the session is idle, the response is held until the user next interacts. The exception is an `asyncRewake` hook: if it exits with code 2, it wakes the idle session immediately.

**Repeated `SessionStart` output.** An async hook on `SessionStart` runs each time the event fires, but running is not the same as being delivered. Claude Code compares the hook's `additionalContext` and `systemMessage` text with what Claude last received from that hook:

| Situation | Output |
|---|---|
| Text matches the last delivery | Skipped |
| Text matches, but a synchronous `SessionStart` hook has added other text since | Delivered |
| Text has changed | Delivered |
| Next run after a compaction or `/clear` | Delivered |

Older releases behaved differently. Before Claude Code v2.1.295, the same text was added to the conversation again on every resume.